**Storing Agent SDK transcripts in Redis**

When session transcripts from the Claude Agent SDK for TypeScript should go to Redis, the setup needs an `ioredis` connection and a key prefix. With Redis on `localhost` port 6379 and the prefix `transcripts`, these become the `client` and `prefix` fields of the reference adapter `RedisSessionStore`, and `query()` receives the result through `sessionStore`:

```typescript
const store = new RedisSessionStore({
  client: new Redis({ host: 'localhost', port: 6379 }),
  prefix: 'transcripts',
})

query({ prompt: 'Hello!', options: { sessionStore: store } })
```

Because the adapter is reference code rather than a published or production-maintained package, the developer copies it in and installs `ioredis`.